**`resumption` and the tool runner's two behaviors**

`resumption`, the parameter that enables the Resumable Messages beta, is accepted by the Claude SDK in its beta Messages methods. How the SDK's tool runner then behaves depends on automatic resuming. Without it, the runner stops at `max_tokens` or at the server timeout. With it, the tool runner resumes the turn for you, and so does the thread helper, the SDK's helper for message threads.